**`Authorization`, `Content-Type` and the body of a Voyage AI embeddings call**

The `Authorization: Bearer $VOYAGE_API_KEY` header authenticates a request to the embeddings endpoint of the Atlas Embedding and Reranking API, and `Content-Type: application/json` declares the body format. The JSON body carries `input`, `model` and `input_type`:

```bash
curl https://ai.mongodb.com/v1/embeddings \
  -H "Content-Type: application/json" \
  -H "Authorization: Bearer $VOYAGE_API_KEY" \
  -d '{
    "input": ["Sample text 1", "Sample text 2"],
    "model": "voyage-4",
    "input_type": "document"
  }'
```

`VOYAGE_API_KEY` holds a model API key from MongoDB Atlas. Keys scoped to a geography use that geography's endpoint in place of `ai.mongodb.com`.